**Anthropic has a "Usage and Cost API" and a "Usage and Cost Analytics API." The names are nearly identical. Which is the newer one?**

The one with "Analytics" in its name. Anthropic launched the Usage and Cost Analytics API in beta on October 29, 2026, to report token usage and cost for both Claude Console and Claude Enterprise organizations. Because it launched as a beta, requests to it carry the `analytics-usage-cost-2026-08-24` beta header.

The plain Usage and Cost API is the older one. It was labeled a legacy API on that same date, and Anthropic stated that it remained supported, so the label didn't switch off existing integrations. A guide titled "Migrate from the Usage and Cost API" was provided for moving an integration across.